**An old stopped session in Claude Code's agent view won't open and tells me there's nothing to resume. Can I do anything with that row?**

That refusal means transcript cleanup has removed the background session's saved conversation, so Claude Code won't open the row in agent view (the research-preview screen behind `claude agents`). Two shell commands still apply, each taking the session's ID:

```bash
claude rm <id>
claude respawn <id>
```

Use `claude rm <id>` if you want the row gone; it deletes the row unless Claude Code refuses the removal. Choose `claude respawn <id>` if you still want the task done, since it runs the session's original prompt again.